Playback in Anthropic's demonstration-based pattern for computer and browser use, called "Teach Mode" in Claude in Chrome, is not strict replay. Anthropic's May 13, 2026 guide for the Claude 4.6 family and Opus 4.7 explains that Claude receives the full recorded demonstration as context and uses it as a guide while reasoning about the live environment. If a button has moved or a menu has been reorganized, Claude can find the equivalent element in the current UI rather than blindly clicking at recorded coordinates.